**Did the agent finish, or was it stopped?**

A dashboard for Claude Managed Agents (beta) wants to label each turn as completed or cancelled. The idle event alone can't settle this. When an agent wraps up its work, the session emits `session.status_idle`, and when a client cuts the turn short with `user.interrupt`, it emits the same event with the same reason. The interrupt itself does appear on the stream before the turn closes. In both situations, the value of `stop_reason.type` is `end_turn`.